**"Test the tunnel": the gate before revocation**

"Test the tunnel" is the step in which you check a Claude Enterprise MCP tunnel with a tool call while replacing the certificate authority (CA) of a server certificate you supplied. It comes after "Stop serving the old certificate" and before "Revoke the old CA". Start it when each install serves the certificate from the new CA. A pass is what allows you to ask an Owner for the revocation, which makes requests fail immediately on any install still using the old CA.